**Giving users and regulators the reasons behind a flag**

A user whose post was moderated, or a regulator looking at a platform's practices, may be owed a clear account of why a decision was made. Being transparent in this way supports both trust and accountability. An application that wants to provide those explanations can moderate its user-generated content with Claude, which is able to write detailed, coherent justifications for its moderation decisions.